**How does World Wide Technology connect Claude to internal data and control access?**

World Wide Technology (WWT) uses two intake paths and a gateway layer, according to Anthropic's case study. Structured data comes in through endpoints, and unstructured data comes in through a dedicated platform. Both paths feed MCP servers, which form the link between Claude and WWT's company data. Those servers sit behind gateways that control who can see what. The case study calls access to Claude only half of WWT's rollout, reasoning that a tool unable to reach company data can't do much of the company's work.